A channel's guest policy is the Claude Tag setting for what Claude does in that Slack channel while a Slack guest is present. Updating it through the Claude Tag API, which is in beta and available to Claude Enterprise organizations only, has a side effect to plan for: the change can end the sessions that Claude is running in the channel at that moment.